**"Your own CA" and "your own server certificate" sound like nearly the same thing to me. For MCP tunnels in Claude Enterprise, where do they diverge?**

They begin identically: you create the certificate authority (CA), then an Owner or Primary Owner adds it in claude.ai. After that, two things differ.

| | Your own CA | Your own server certificate |
| --- | --- | --- |
| Location of the CA key | In the deployment | In your own certificate system |
| Issues and renews the server certificate | The tunnel stack's setup component | You |

The server certificate here is the one for the tunnel stack's proxy. If the CA key has to stay out of the deployment, or you deploy with `kubectl apply` or Kustomize, you need your own server certificate.